The tres-wallets-upload skill in the TRES Finance plugin for Claude Code handles file uploads in Option A of Step OC-2. Claude is told to read the CSV or Excel file with pandas or openpyxl from `/mnt/user-data/uploads/`. The expected columns are flexible: `name`, `address` (or `identifier`), `network` (or `platform`), and the optional `tags` and `description`. Header names are normalised case-insensitively, with spaces stripped and aliases accepted. Claude parses the rows into a list of wallet dicts and continues to Step OC-3.